**Test specification for a preserved-thinking break tracker**

*Scope.* The tracker is in-house code that reads logs from a Claude API application on Claude Mythos 5.1, a model with preserved thinking. In `drop_block` mode, the API drops thinking blocks that come after an edit to earlier history and reports each drop as an `input_transformations` entry with a `path`. The cases below use fixtures only and call no API.

**Case 1: repeated failures.** Fixture: ten turns, one history edit at turn 3, entries on eight responses. Expected: one break.

**Case 2: plain thinking.** Fixture: an entry whose `path` resolves, in the request body that was sent, to a `thinking` block. Expected: the tracker's key equals that block's `signature`.

**Case 3: redacted thinking.** Fixture: the `path` resolves to a `redacted_thinking` block. Expected: the key equals the block's `data`.

**Case 4: moved block.** Fixture: a dropped block reappears at a lower index after the client truncates or compacts the history. Expected: that block is counted once. A tracker keyed on `path` fails here, because the path changes while the block does not. The record should still retain the path, as the replay script `drop_block_probe.py` does.

**Case 5: locating the edit.** Fixture: each request logs a client-side digest, meaning a hash of the canonical `system`, the name-keyed `tools`, and `messages` up to each replayed thinking block. One request's digest differs from what was logged before. Expected: the tracker labels it as the request after the edit.